Gareth, a freelance web developer, is returning a client's loaner laptop on which he ran Claude Code under his own Claude account. He checked Settings > Account for that sign-in, since Claude Code sign-ins can be listed there with other sessions, but it doesn't appear.

When Claude Code sign-ins aren't listed in Settings > Account, the place to look is Settings > Claude Code, where he can manage his authorization tokens. Clicking the trash can icon removes a token and logs him out of Claude Code. This route suits Gareth because removing the token leaves him signed in everywhere else. Logging out of all active sessions would also end his Claude Code access, but it would sign him out of his browsers, phone and desktop apps at the same moment.